A contact center agent with years on the phones wants to know what the companies building automated agents expect her job to become. ASAPP, which powers its customer service products with Claude, has a stated vision, described in Anthropic's case study. It is a future where customer service roles evolve to focus on higher-leverage, uniquely human skills while AI handles routine conversations. This is ASAPP's aim for the future, and the case study attaches no date to it. ASAPP also recognizes that organizational adoption takes time even though technology advances rapidly, and that a business process transformation involving millions of people requires careful, thoughtful implementation. Michael Griffiths, Senior Director, Data Science at ASAPP, said, "Claude fundamentally changes what's possible in automated customer care."